# Comparing two Claude Code cloud features: `/big-bets` and auto-fix

Both features put Claude to work in a cloud session, but at different stages. `/big-bets` helps choose a job before it begins, while auto-fix tends a pull request that is already open.

**What question does each one answer?** `/big-bets` finds large jobs, like a cost fix or a new feature, and orders them by how much money they could earn or save. Auto-fix has Claude watch a PR and respond automatically to review comments and CI failures.

**What does Claude work from?** For `/big-bets`, Claude researches a repository or an idea using material such as the code, issues, git history, and the web. With auto-fix, the input is the PR's GitHub events.

**Who decides?** After `/big-bets` shows an estimate for each job, you select what Claude works on. Under auto-fix, Claude pushes a fix itself when it is confident and no earlier instruction conflicts, then explains the change in the session.

**When does `/big-bets` fit?** Use it on a personal or work project when a large bill keeps growing, when revenue goes unbilled or customers are leaving, or when a goal seems out of reach and you want Claude's build time set against a human team's. It can also value and rank an idea, with or without a repository.

**What are the conditions?** `/big-bets` is a public beta on some plans and is unavailable to organizations with the HIPAA configuration. Auto-fix needs the Claude GitHub App on the repository.